**My request for Admin rights is stuck in a queue. Is OpenTelemetry tracing of our Claude calls blocked until it clears?**

Only one half of it is. Claude offers two kinds of OpenTelemetry tracing, and SDK tracing requires no permission at all. You set it up in your own code: install the Anthropic SDK, then register a tracer provider. From that point, clients that use the SDK produce spans (records of single steps) for things like Messages API requests and client tools run by the tool runner.

API tracing is the half that has to wait, because it requires the Admin permission. Running SDK tracing and API tracing together also requires Admin, so the combined setup stays out of reach until your access comes through.